**Environment selector options**

The environment selector in the Claude desktop app's Code tab determines where a Claude Code session runs. It is the first control in the row under the prompt box. Its choices are **Local**, for a project folder on your computer; **Cloud**, for sessions in the cloud; **SSH**, for a remote machine reached over SSH; and **WSL**, for a WSL 2 distribution. The WSL option applies to Windows.